# Briefing: How the Cash Flow Snapshot Skill Handles the Payroll Question

**Subject.** The cash-flow-snapshot skill in Anthropic's Small Business plugin uses "Will I make payroll next month?" as its quick-start prompt. It is also intended for users who ask "forecast my cash flow" or "will I make payroll," who mention "runway," or who say "cash crunch."

**Why the balance comes first.** The skill treats "will I make payroll" as a question about the balance, not the net. It therefore tells Claude always to establish the starting cash balance and never to assume one. Claude either pulls the figure or asks: "What's in the business account right now, and as of what date?"

**What the ledger contributes.** Bank and cash balances, with their as-of date, become the opening balance. MYOB holds none. A connected ledger also provides:

- the aging report for accounts receivable (AR): customer name, invoice amount, invoice date, due date and days outstanding;
- accounts payable (AP): vendor name, amount due and due date;
- recurring fixed costs such as rent, payroll and subscriptions.

**Where the payroll figure comes from.** With Gusto connected, the skill pulls the date of the next payroll run, its expected amount and the regular pay-schedule cadence. These are used in place of inferring payroll from recurring transactions. A conflict between Gusto and the ledger is settled in Gusto's favor for both timing and amount, and the output has to say so.

**If nobody knows the balance.** The output is headed "no opening balance — net change only", and cash-on-hand is dropped from the risk flags.